**Text selection gestures in fullscreen rendering**

In-app selection in Claude Code's fullscreen rendering (research preview) supports several gestures. Click and drag to select text anywhere in the conversation, double-click for a word, file path, or URL, and triple-click for the line. Clicking where the text starts and then `Shift`-clicking where it ends selects without dragging. Some terminals don't select on `Shift`-click; in those, double-click a word, extend with `Shift` and the arrow keys, and press `Ctrl+C` to copy.